While reading logs for a language-tutoring app, a Java developer spots something odd. One server error from the Claude API was attempted again automatically, and another with the same 5xx status was not. He suspects a bug in the client library.

The response headers are the place to look. The Anthropic Java SDK normally decides on a retry from the kind of failure: connection errors and timeouts, 408, 409, 429 and 5xx. When a response includes an `x-should-retry` header, whose value is `true` or `false`, the SDK follows the header instead of the HTTP status. A 5xx marked `false` is not retried, and a response marked `true` is. He can check by catching `AnthropicServiceException`, the class that every error-response exception extends, and reading `e.headers().values("x-should-retry")`, which returns the header's values as a list.